Titan MCP is the integration that connects Claude to a Titan business email account, and it uses OAuth 2.0. The Titan Email listing in the Claude marketplace pairs that detail with a statement about credentials, telling users that "Claude never receives your Titan password." According to the listing, then, Claude works with the account's email, calendar, tasks and contacts without being given the password.